**Q: Do I have to wait for the whole answer before I can show which web searches Claude ran? I'd like them to pop up live while text streams.**

You don't have to wait. With Claude for Foundation Models, the beta Swift package for the OS 27 betas, each snapshot from `streamResponse(to:)` exposes `transcriptEntries`. Walk those entries the same way you would walk `session.transcript`, checking each segment for server-side tool activity or text:

```swift
for try await snapshot in session.streamResponse(to: prompt) {
  for case .response(let entry) in snapshot.transcriptEntries {
    for segment in entry.segments {
      if let activity = entry.claudeServerToolActivity(for: segment) {
        if case .webSearch(let search) = activity.content { print("Searched for \(search.query)") }
      } else if case .text(let text) = segment {
        print(text.content)
      }
    }
  }
}
```

Snapshots are cumulative, so redraw the view from each one.